A developer at an engineering firm saves code snippets and Markdown drafts that Claude produced in claude.ai chats into a knowledge base. Her integrity check hashes each download and compares it with the reported checksum, and every comparison fails.

She is hashing the whole response body. These drafts are artifacts, versioned documents that the assistant generates, and the Compliance API for Claude Enterprise returns an artifact version as a JSON object. The text is in `content`, alongside `title` and `artifact_type`.

Get artifact metadata computes `size_bytes` and `md5` over the UTF-8 encoding of the version's text alone. The check should parse the JSON from Download artifact content, take the `content` value, and encode it as UTF-8. The byte length of the result compares with `size_bytes`, and its MD5 digest compares with `md5`. Both requests use the same `version_id` from the message's `artifacts` array.